**We have a contractor on site who also supports two other agencies and has a Claude for Government login for each. Is there a feature for that situation?**

That is the typical case for tenant restrictions in Claude for Government. They help when someone using your network may have accounts in several agencies' tenants (each agency's own deployment) and you want work performed from your network to remain in your tenant. Your network proxy injects an `Anthropic-Allowed-Tenant-Ids` header listing the tenants you allow. If it lists only yours, the contractor can use your agency's account through that proxy, while requests made with the other agencies' accounts are refused. Traffic that bypasses the proxy is not restricted.